The `prev_page` field in a Claude Managed Agents (beta) list response can be in one of three states. A cursor value means an earlier page exists. `null` means the response is the first page of an endpoint that supports backward pagination, and currently `GET /v1/sessions` is the only such endpoint. No field at all means the endpoint doesn't support paging backward. A first page of sessions therefore includes:

```json
"prev_page": null
```